Look-back re-reads are repeated reads of a fixed past window of the Compliance API Activity Feed, and an existing full-feed integration should add two of them for Security posture activities. One runs on every scheduled pass with `created_at.gte` set to 4 hours ago. The other runs once a day with a 15-day window and also reads an activity that becomes queryable up to 14 days after its `created_at`. Deduplicating on the activity `id` is required, because consecutive runs overlap.